**A second opinion on irrigation layouts**

Landscapers get sprinkler layouts from a design app in which one agent handles each yard from start to finish. The developer has bolted on a separate call to another model to critique the approach, then copies the critique back by hand.

An advisor in Claude Managed Agents (beta) covers this. It is a model that the session's primary thread consults mid-turn for guidance, such as planning an approach or reviewing work. The primary thread keeps doing the work, so the feature fits a task that one agent should carry out with outside judgment at key moments, like the initial plan or a final review.

Three limits apply. Only the primary thread can consult the advisor, so subagents cannot. Consultations are billed at the advisor model's rates. Advisor models and the `multiagent_20261001` type are unavailable on Amazon Bedrock.